Text should appear on the console the moment it arrives when a tool built with the Claude API Rust SDK streams a reply. For every event that the loop receives, the tool tests for new text, writes it with no trailing newline, and flushes stdout. The test is `event.text_delta()`, and this block belongs in the body of the `try_next()` loop:

```rust
if let Some(text) = event.text_delta() {
    print!("{text}");
    std::io::stdout().flush()?;
}
```

Importing `use std::io::Write;` makes `flush()` available.